A text-adventure game runs sessions of several hundred turns, and the developer wants smaller requests. The idea is to stop sending some of Claude's old reasoning about early chapters, provided the recent reasoning stays usable.

The Claude API allows this under preserved thinking, where thinking blocks from earlier turns are replayed and verified. Three patterns of removal are permitted: from the start of the history (oldest first), from the end, or all of them. In every case the blocks that remain must form an unbroken run of the original sequence. With thinking blocks numbered 1 to 10, keeping 4 through 10 fits the rule, and so does keeping 1 through 7. The cost is the reasoning that was removed; the kept blocks remain valid. For the game, trimming oldest first matches the goal of retaining reasoning about the current chapter.